An IT administrator at an engineering firm supports many developers who use Claude Code. He has been asked to keep the tool's file edits inside each developer's project, and he would prefer to arrange it centrally instead of asking everyone to configure it by hand.

An organization can do this by deploying `permissions.blockWritesOutsideWorkingDirectories` in managed settings. The setting makes Claude Code's Write, Edit, and NotebookEdit tools refuse paths outside the working directories, in every permission mode.

Before the rollout he should check versions, because the setting requires Claude Code 2.1.314 or later. Anyone on an earlier release needs to update first. His note to the developers should also state what the setting leaves uncovered, namely shell commands, MCP tools, and hooks, and that sandboxing is the way to limit where shell commands write.